**Q: Too many eval items to review by hand. Any quick way to find the broken ones when comparing Claude API configurations?**

Use inverted items as a smoke test. An inverted item is one where a clearly weaker variant outscores a clearly stronger one. Compare per-item scores for two variants with an obvious gap in strength and list the items where the order flips.

Such a result is far more often a bug in the case or the grader than a real inversion of ability. That makes the list a good place to spend close reading time. For each item, read the prompt, the expected answer and how the grader scored both outputs before concluding that the weaker variant truly did better.